One hook, named `register.tsx`, is the only component shown under "What's included" for a Claude marketplace plugin that offers an open gallery of animated backgrounds for Claude Desktop. No other item appears in that list. The plugin in question is Backdrop, which BasaltLabs makes.